**`src/server.ts` and `src/server-http.ts` in the Managed Agents TypeScript MCP server**

`src/server.ts` and `src/server-http.ts` are the two entrypoints of the Claude Managed Agents TypeScript MCP server quickstart in anthropics/claude-quickstarts. The first, `src/server.ts`, runs as a local process that speaks stdio, and it serves Claude Desktop and Claude Code. The second, `src/server-http.ts`, uses Streamable HTTP and serves claude.ai, which connects to it as a custom connector through a deployed URL and a bearer token.